**Q: I'm parsing browser tool calls from the Claude Messages API. What fields does each call block have, and how can I tell who triggered it?**

Browser tool use blocks, such as `BrowserScrollToolUseBlock`, have six fields. `type` is `"tool_use"`. `id` is a string matching the pattern `^[a-zA-Z0-9_-]+$`. `input` is specific to the tool, for example `BrowserScrollInput` for scrolling. `name` identifies the tool, such as `"scroll"`, and `toolset_name` is `"browser"`. The remaining field, `caller`, answers your second question. It is a `ToolUseCaller` that identifies which party invoked the tool call: either the model directly, or a server tool acting on the model's behalf.